Retiring a hackathon-judging bot, its maintainer gets a `400` from the Claude Admin API when removing the bot's machine identity, and also worries that rerunning the script will fail on items already handled.

Order explains the error. In Workload Identity Federation (WIF), a federation rule binds an issuer (a registered identity provider) to a service account. Archiving an issuer or a service account returns `400` while a live rule references it, so the rule is archived first. In the Python SDK, with an `org:admin` OAuth token:

```python
client = anthropic.Anthropic()

client.organization.federation.rules.archive("fdrl_01ABCDEFabcdef0123456789XY")
client.organization.service_accounts.archive("svac_01ABCDEFabcdef0123456789XY")
client.organization.federation.issuers.archive("fdis_01ABCDEFabcdef0123456789XY")
```

Reruns are safe. Archiving is an idempotent soft delete, so archiving an already-archived resource succeeds. Archived resources are hidden from lists by default and reappear with `include_archived=true`.